**Shouldn't a permissions problem look like a permissions error? My federation profile gets "not found" on federation rules.**

Not with these endpoints. When the Anthropic Terraform provider uses a federation profile or login that lacks the `org:admin` scope, the Claude API answers "not found" for service accounts, workspace service accounts and federation resources. The resource may well exist.

A second cause produces the same answer: a login that holds `org:admin` but belongs to someone who is no longer an organization admin. API keys behave differently and get a clear refusal instead.

Check the credential's scope first, and then the role behind it. These resources need an `org:admin` token whose user or service account has the admin organization role.